Rafael's protocol-checking skill performs well in the long conversation where he built it, but he cannot tell whether the skill's instructions or all that earlier discussion deserve the credit.

A clean test, described in the Claude Academy course AI Fluency for Scientists (beta), gives Claude only the skill to go on. Rafael starts a new chat. If memory is on, he turns it off for this chat only, and he does so before sending his first message; the Help Center explains how. Then he sends:

```
Make up a realistic input for my [name of your skill] skill and show it to me. Then use the skill on it.
```

He sees the made-up input and the skill's result, which he can then grade.